Plugin authors who need data to last across updates of a Claude Code plugin got a place for it in release 2.1.78. That state outlives plugin updates, and removing the plugin with `/plugin uninstall` asks first before the data is deleted; the variable for it is `${CLAUDE_PLUGIN_DATA}`. Agents shipped inside plugins also gained new frontmatter options in 2.1.78, namely `maxTurns`, `disallowedTools` and `effort`.